# Four mistaken beliefs about clients for Managed Agents dynamic workflows

Claude Managed Agents (beta) lets an agent start *workflow runs* for jobs with many pieces. Developers using the Python or TypeScript SDK often misjudge where the client's job begins and ends.

**"My code has to drive the workflow."** It does not. The client reads a single session event stream and reacts to five event types: `workflow_run.created`, `workflow_run.status_ended`, `agent.custom_tool_use`, `session.status_idle` and `session.status_terminated`. There is no orchestration code to write.

**"Then the SDK must run my custom tools too."** This part does belong to the developer, who writes a function that runs the tool and returns its result as text. It is invoked as `call_tool(event.name, event.input)` in Python or `await callTool(event.name, event.input)` in TypeScript, and only for calls whose `evaluated_permission` is `"allow"`.

**"A call that needs confirmation will resolve eventually."** A call that pauses for confirmation (under `always_ask`, or `auto` with no determination) has `evaluated_permission` set to `ask`. The basic loop skips it, so it waits indefinitely. The remedy is an added branch that answers each `agent.tool_use`, `agent.mcp_tool_use` or `agent.custom_tool_use` marked `ask`, denying when nobody is attending. A branch that approves everything is the wrong remedy, since it converts `always_ask` into always allow.

**"An error event closes the run."** A `workflow_run.error` is not the end of a run, and the loop has no branch that removes a run because of it. The client keeps a set of open run IDs, and an ID leaves that set solely on `workflow_run.status_ended`. How the run finished is read from `event.result.type` on that event.